**Published artifacts: deleted with the project or kept?**

Kept. When you remove a project in the new projects experience with the Delete project endpoint of the Compliance API (Claude Enterprise organizations only), any artifacts that the project's sessions published remain. The call targets the project, its remote sessions, its attachments and the memory Claude keeps for it, and published artifacts fall outside that. Other leftovers are only possible, since some remote sessions, chats or scheduled tasks *can* remain. Published artifacts are not in that uncertain group, so count on them still existing after a 200 response.